A developer asked to add AI features to a finance product would rather begin from worked examples than from a blank file. Campfire's engineers took that route when building Claude into their accounting software. According to Anthropic's case study, the Campfire engineering team, led by CTO Paul Nichols, used Claude's financial "recipes" API framework for rapid deployment.

John Glasgow, CEO and Founder of Campfire, described the benefit this way: "Our engineering team found a lot of value in Anthropic's 'cookbook' to build AI into our product." The effect reached planning as well as coding. The case study says the framework enabled Campfire to optimize its roadmap so as to save the largest number of customers the most amount of time.